**How to work through Anthropic's Prompt Engineering Interactive Tutorial**

These steps follow the README of the GitHub repository anthropics/prompt-eng-interactive-tutorial.

1. **Read the warning first.** The tutorial is no longer maintained, because the models it was written for have been retired. According to the README, the repository will be archived on or after December 21, 2026.

2. **Pick a format.** The course exists in the repository and also in Google Sheets, where it uses Anthropic's Claude for Sheets extension. The README advised using the Sheets version, calling it "more user friendly."

3. **Start at the beginning.** Open `01_Basic Prompt Structure`. The course has 9 chapters and an appendix of more advanced methods, and it is meant to be followed in chapter order.

4. **Finish the Beginner level.** After Chapter 1, Basic Prompt Structure, go to Chapter 2, Being Clear and Direct, and then Chapter 3, Assigning Roles. Those three chapters make up the whole level.

5. **Experiment at the end of each lesson.** Scroll to the bottom to find the "Example Playground," an area set aside for trying variations on that lesson's examples. Its purpose is to let you see for yourself how Claude's responses shift when the prompt changes.

6. **Do the exercises.** Every chapter consists of a lesson and a set of exercises. An answer key, kept in a Google spreadsheet, is linked from the README.

7. **Continue in sequence.** Move through the remaining chapters up to Chapter 9; the appendix is listed after it.